Two sets of permissions must be in hand before someone applies for Enterprise Frontier Safeguards (EFS, in beta) on Claude Models on Google Cloud (Anthropic managed). For any Claude organization that the company previously linked in Anthropic's Verification Portal, the applicant has to be an Organization Admin. The applicant also needs a way into the Console from Google Cloud, granted on the project whose Claude organization is applying. The role that provides it is `roles/claude.admin`.